**Q: If the Claude add-in for Office rejects our collector URL, do the logs fall back to Anthropic?**

No. Once Claude for M365 has loaded a custom OpenTelemetry collector address that it refuses, it sends no traces or logs at all, neither to that collector nor to Anthropic. Metrics are not affected by the refused address.

This case is distinct from a collector set in the claude.ai admin console that has not loaded yet, or whose read has failed. In that situation, traces and logs do go to Anthropic through the allowlist filter until the collector loads or a later read succeeds. A loaded but refused address stops them completely.